# Glossary: certificate terms for MCP tunnels in Claude Enterprise

**Tunnel stack.** The software you deploy for an MCP tunnel. Two of its parts matter for certificates: the proxy and the setup component.

**Setup component.** The part of the tunnel stack that can do certificate work for you. The amount of work you leave to it is what distinguishes one certificate option from another.

**Certificate option.** One of three arrangements for an install: a setup token, your own CA, or your own server certificate.

**Certificate authority (CA).** Every option involves a CA that has to be created and then added. With a setup token, the setup component performs both steps. With either of the other two options the steps are split between people: you create the CA, and an Owner adds it.

**Owner.** A person with the Owner or Primary Owner role. When the CA comes from you, an Owner adds it in claude.ai.

**Server certificate.** The certificate for the tunnel stack's proxy. Bringing your own certificates always means producing the CA yourself, but producing this certificate is optional.

**Your own certificates.** The collective name for the "your own CA" and "your own server certificate" options.

**Setup token.** The credential that gives its name to the option in which the setup component creates and adds the CA. A stack that uses your own certificates does without it.

**Connect token.** A separate credential that the stack needs even when you bring your own certificates. Because an Owner adds the CA in claude.ai, such a stack runs with a connect token, no setup token and no access to `api.anthropic.com`. That makes your own certificates the fit for a deployment that can't be given a setup token or that access.